`composer require` is given two package names when it installs Anthropic's official PHP SDK for calling Claude. The first, `anthropic-ai/sdk`, is the SDK. The second, `guzzlehttp/guzzle`, is Guzzle. Both go on one line:

```bash
composer require "anthropic-ai/sdk" "guzzlehttp/guzzle"
```

Two cloud clients need a further package that this line does not name. Reading AWS credentials from the environment for Amazon Bedrock needs `aws/aws-sdk-php`, and the Google Vertex AI client needs `google/auth`.